Does the app need a fresh ID token after the first sign-in? Is a logged-in customer attaching Claude to an existing account? Should the URL's parameters stay hidden from the browser? Each yes alters the opening redirect of the Sign in with Claude beta on Claude Platform. The first calls for a refresh token, the second for a form rather than a link as the starting point, and the third for a pushed authorization request, which involves one more call from the app's back end.